Prefilling means ending the `messages` array of a Claude Messages API request with an `assistant` message so that the model continues that text. The API allows it on only one group of models: Claude 4.5 and earlier, and only while the model isn't retired on the platform that the request goes to. On every other model, Claude Opus 5.6 (`claude-opus-5-6`) among them, the same request shape returns a 400 error. The Model deprecations page shows whether a given model is retired.